A page can become unreadable in the other color theme, and a copy button can fail because the sandbox blocks the clipboard API. Skills in Anthropic's small-business plugin are told to guard against both. They always include dark mode, and they test the clipboard and ship a manual-select fallback:

```js
function fallbackSelect(btn) {
  const range = document.createRange();
  range.selectNodeContents(btn.nextElementSibling);
  const sel = window.getSelection();
  sel.removeAllRanges();
  sel.addRange(range);
  btn.textContent = 'Selected — press Cmd/Ctrl+C';
}
```

The two instructions, "Do not skip dark mode" and "Do not assume the clipboard API works", come from the plugin's `shared/artifact-style.md`, much of which exists to keep pages readable in both themes.